A finance controller who must defend job prices to management worries about one thing: an assistant that runs several procedures in a row might work from a rough recollection of each and skip the checks.

The `rfq-to-quote` skill in the Claude for Manufacturing plugin addresses this with a direct instruction. It chains three member skills, `customer-inquiry-intake`, `data-consolidate` and `quote-build`, and tells Claude that every member step runs through its member skill: "load its SKILL.md before the step, and produce what it produces." A SKILL.md is the file that holds a skill's instructions.

The skill gives its reason. A chain that prices from memory of its members drops exactly the rules that make the price defensible, and it names three of them: the hours ladder (kept in `../quote-build/reference/hours-ladder.md`), the default variance threshold and the outbound check.